Code written by a sandboxed command can escape the sandbox in a Claude Desktop Code session on Claude for Government through git hooks. The sandboxed command changes a hook script stored in the working tree, or another file git runs at commit time, and an unsandboxed commit then executes it. This path opens when a user lists `git commit` under `sandbox.excludedCommands` in their Claude Code settings.